**Q: First time bringing my own KMS key to Claude Platform on AWS. At what point do I find out whether I configured it wrong?**

You find out when you attach the key to a workspace. Claude Platform on AWS has no **Verify** step for customer-managed encryption keys (CMEK), so the attach is the first place a faulty key shows itself. A mismatched key policy, a key in the wrong region or missing permissions all surface there.

A failed attach can be retried. Work out the cause, correct it, and then click **Save** again. If the cause isn't obvious, the denied `kms:` event in CloudTrail in the key's account shows which principal made the call.